An end-customer ZDR application, through which a Claude Platform vendor's customer asks Anthropic for zero data retention (ZDR) on Covered Models, is meant for an applicant that satisfies all three of these conditions:

- It is an established company that Anthropic can verify from public records.
- It holds a direct agreement with the vendor.
- It uses the vendor's product for its own internal business use.

Companies that buy API access from the vendor, whose user profiles are `passthrough`, cannot get ZDR through this application.